Checking whether payroll can be met starts with the books, so a ledger is the base: Zoho Books, Xero, QuickBooks, NetSuite or MYOB. Further detail can come from a mail account (Gmail or M365), from PayPal, Square and Stripe, and from one payroll system, Gusto or QuickBooks Payroll. Uploaded CSV files and timesheets serve as the fallback. This is the set of data sources used by plan-payroll, the payroll-planning skill in Anthropic's Small Business plugin.